The cost spreadsheet for a warehouse inventory tool has two cells for Claude Opus 5: $5 per million input tokens and $25 per million output tokens. Its owner now plans to run stock summaries overnight in bulk and reuse a long product catalog across requests, and two cells no longer describe the bill.

The Claude Platform Pricing page carries the full price list, with batch discounts and prompt caching rates included:

https://platform.claude.com/docs/en/about-claude/pricing

For Claude Opus 5, the Batch API takes 50% off both input and output. Prompt caching, which stores prompt content for later reuse, costs $6.25 per million tokens for a 5-minute cache write, $10 for a 1-hour cache write, and $0.50 for a cache read. Cache read rates differ by model, so the owner should look up each model on the Pricing page when comparing alternatives such as Claude Opus 5.6.